On-premises developers can reach a Claude apps gateway deployed with the example AWS Terraform module only if routing into the VPC already exists, through Direct Connect or VPN. That plumbing belongs to the operator or network team, and the anthropics/claude-code module does not create it. Even with a route in place, the internal load balancer's security group lets in traffic only on port 443 and only from the range set in the `terraform.tfvars` variable `corporate_cidr`.